Support tickets in a queue do not depend on each other, so the knowledge base searches run for one ticket have no use once the agent moves to the next. Every ticket still produces a substantial volume of tool results. Those two properties make it reasonable to discard detail early and keep only a summary, which is why the Claude Cookbook dated November 24, 2025 compacts at 5k tokens in its demonstration. The setting is `"context_token_threshold": 5000` in `compaction_control`, used with `tool_runner` in the Anthropic Python SDK (0.74.1+). For Opus 4.6 that cookbook advises server-side compaction.